Suppose a home-renovation estimator keeps its own copy of each long Claude API conversation and shortens it in application code. The target model runs the preserved-thinking check, under which rewriting earlier turns invalidates every later thinking block (the model's reasoning kept in the history).

Two client-side reductions remain valid on such models. One is a compaction that replays nothing earlier: the app continues from one summary message, with none of the old turns sent alongside it. The other is a prune, such as collapsing long material lists to single lines, after which the client removes every later thinking block. That second option gives up the reasoning those blocks held.

Pruning while keeping the later thinking blocks is not valid. If the team wants neither option, server-side context editing and compaction do not count as edits. Anthropic's Preserved thinking page lists the affected models.